**Searching and listing legal matters from Claude**

Legal matters, their attributes and their categories each have a tool named for them in a plugin on the Claude marketplace. Matters themselves correspond to `search_matters`, attributes to `search_matter_attributes`, and categories to `list_matter_categories`. These three tools come with the Brightflag plugin, which connects Claude to Brightflag, an Enterprise Legal Management platform for corporate legal teams and outside counsel.